A backend engineer is writing the failure handling for a tool that manages her company's members and keys. She wants to know which named failures to branch on.

The Claude API's Organization reference defines five error codes, each with an HTTP status and its own details object:

- `org_member_limit_exceeded`: 400, `OrgMemberLimitExceededErrorDetails`
- `api_key_requester_unconfirmed`: 403, `APIKeyRequesterUnconfirmedErrorDetails`
- `rbac_role_not_found`: 404, `RBACRoleNotFoundErrorDetails`
- `concurrent_membership_change`: 409, `ConcurrentMembershipChangeErrorDetails`
- `change_outcome_unknown`: 503, `ChangeOutcomeUnknownErrorDetails`

Each error has an `error_code` field and a `details` field, and the object in `details` carries the same `error_code` string. A 409 error of this kind, for example, has `details` of type `ConcurrentMembershipChangeErrorDetails` with `error_code: "concurrent_membership_change"`. Since the five codes use five different statuses, her handler can pair each `error_code` with the status it is expected to arrive with.